# How to deploy Claude Desktop on 3P with Bedrock Mantle

These steps connect Claude Desktop on 3P (Claude Desktop running against a third-party inference provider) to Amazon Bedrock Mantle, Amazon Bedrock's Anthropic-native API surface.

## In AWS

1. Enable Claude models in your AWS account. The IAM Identity Center steps that belong to the standard Amazon Bedrock setup are skipped.
2. Open the Amazon Bedrock console for the same account, go to **API keys** and generate a key, either long-term or short-term. This Amazon Bedrock API key is your Mantle bearer token.

## On an evaluation device

1. Open the in-app configuration window from **Developer > Configure Third-Party Inference…**.
2. In the **Connection** section, set **Inference provider** to **Bedrock Mantle**.
3. Complete the credentials card:

| Field | What to enter |
| - | - |
| Credential kind | **Static API key**, or **Helper script** if an executable (a credential helper) supplies the token |
| AWS region | A region such as `us-east-1` |
| AWS bearer token | The key from AWS, when the kind is **Static API key** |
| Bedrock base URL | Optional |

4. Under **Models**, add one or more **Model list** entries. This step cannot be skipped. Mantle has no model-list endpoint, so the app cannot discover models and `inferenceModels` is required.
5. Click **Export**. You get a `.mobileconfig` file for macOS or a `.reg` file for Windows.
6. Deploy the exported file with your mobile device management (MDM) tool.